**Draining** comes with a five-item preservation list for customer-owned Amazon S3 storage in Enterprise Frontier Safeguards (EFS), a beta. The status means that a workspace used the bucket before and none uses it today. While it shows, leave these in place: the bucket, its versioning, its lifecycle rules, its KMS key and its IAM roles. If you can't delete the bucket's storage destination, talk to your Anthropic account team before you remove Anthropic's access.